A news-clipping pipeline tunes its connections to Claude carefully: separate connect and overall time limits, a cap on connections, and a fake network layer for tests. All of these were built with `httpx` under the 0.x `anthropic` Python SDK, and the team is now upgrading to 1.x.

With 1.x, HTTP objects passed into the SDK must come from `httpx2`, the API-compatible fork of `httpx`. The rule covers `Timeout`, `Limits`, the transports that carry requests (`HTTPTransport`, `AsyncHTTPTransport` and `MockTransport`), and whole `Client` or `AsyncClient` instances given as `http_client=`.

```python
import httpx2
from anthropic import Anthropic, DefaultHttpxClient

client = Anthropic(
    timeout=httpx2.Timeout(60.0, connect=5.0),
    http_client=DefaultHttpxClient(transport=httpx2.HTTPTransport(retries=1)),
)
```

Class names stay the same in the fork, so the edit changes only the package each object comes from.